Raj, a founder building a support agent, sets it up from inside Claude Code and wonders whether the new agent will use its tools freely or weigh the risky steps first.

He runs the onboarding command:

```
/claude-api managed-agents-onboard
```

Claude Code 2.1.318 changed this command's default. A new agent's built-in tools, and a quickstart template's MCP tools, get the `auto` permission policy, which is labeled "Judge risky actions". The default matches the Claude Console. If Raj accepts it, his agent's built-in tools start under `auto`, and so do the MCP tools of a quickstart template if he picks one. To opt out, he says "run without asking".